**Why limits on an unattended agent belong in the system**

No person can be counted on to review each step of an agent that works unattended in code and internal systems, Anthropic argues, so the system has to carry the limits itself. The company sums this up by saying that "agent security starts with architecture." It gave this reasoning in November 2026 to explain the four security principles behind Claude Managed Agents.